An operations lead at a furniture workshop expected to point Claude Code at Asana, click through a login and be finished. He is surprised to learn that he needs credentials of his own first. According to the Asana plugin for Claude Code, Asana's V2 MCP server does not support Dynamic Client Registration, so there is no zero-config connect. Each user must bring their own client_id and client_secret.

He gets both by creating an OAuth app in the Asana developer console at https://app.asana.com/0/my-apps, registering the Redirect URL `http://localhost:8080/callback`, and copying the Client ID and Client Secret. He then supplies them when he runs `claude mcp add` in his terminal: the ID as the value of `--client-id`, and the secret at the hidden prompt that `--client-secret` opens. The plugin's `/asana-setup` command prints these steps.